# Troubleshooting: a `Glob` or `Grep` result is missing files

**Applies to:** the TypeScript Agent SDK (`@anthropic-ai/claude-agent-sdk`).

**Symptom:** a file that should match a search doesn't appear in the tool result.

**Background:** the `Glob` tool lists the paths that match a glob pattern, ordered by modification time. Its result has this shape:

```typescript
type GlobOutput = {
  durationMs: number;
  numFiles: number;
  filenames: string[];
  truncated: boolean;
  stoppedByMessage?: boolean;
  totalMatches?: number;
  countIsComplete?: boolean;
};
```

Work through these checks.

1. **Was the `Glob` list cut short?** Read `truncated`, then look at `totalMatches`, which reports how many files matched before truncation.
2. **Is that total exact?** A `countIsComplete` of false means the underlying search truncated its own output, so `totalMatches` is a lower bound. Claude Code v2.1.191 or later is needed for both `totalMatches` and `countIsComplete`.
3. **Did a message interrupt the search?** On `GlobOutput` and on `GrepOutput`, the result type of the `Grep` tool, `stoppedByMessage` is `true` when a message sent to Claude stopped the search. Treat such results as possibly partial. This field needs Claude Code v2.1.354 or later.
4. **Did `Grep` stop early?** `GrepOutput` has an optional `timedOut` field. A value of `true` says that the search ended early and may have missed results. It needs Claude Code v2.1.317 or later, and `GlobOutput` has no field of that name.

**Caveat:** a Claude Code version older than those listed doesn't provide the field in question, so a missing `timedOut` or `stoppedByMessage` there tells you nothing about completeness. The SDK version tracks the Claude Code version that it bundles; SDK v0.3.191, for example, bundles Claude Code v2.1.191.